A legal operations analyst is mapping how files move in and out when lawyers use Clio from Claude: documents going in for review, tables and drafts coming back out. He wants the exact tool names for his diagram notes. The Clio plugin's document tools include:

```
attach_document
get_file_status
show_documents
list_collections
read_review_table
list_output_documents
get_output_document
export_document
```

These correspond to work the plugin describes: reviewing a set of contracts or filings into a review table with one row per document and one column per question, checking citations in a supplied document, and exporting drafted memos, letters, clauses and motions to Word or PDF. The plugin requires Clio Work.